Broad peaks rather than narrow ones come from setting `--narrow_peak` to false, since its default is true, according to the bio-research plugin's reference in anthropics/knowledge-work-plugins. Tuning the MACS2 peak caller to the sequencing read length is the job of `--read_length`, set to 50 unless changed. The choice among the listed genomes `GRCh38`, `GRCh37` and `mm10` has no preset value and is made with `--genome`. All three options belong to the nf-core/atacseq pipeline, version 2.1.2.